**Q: We manage Claude Desktop policy centrally. If a developer opens an SSH remote session to a build server, does our policy still apply, or does the server decide?**

Both play a part. In a Claude Desktop SSH remote session, Claude Code runs on the remote host, so that machine's operating system, packages and settings affect how your policy takes effect. Most of the policy that Claude Desktop applies to a local Code session carries over to the host. The exception is a host that has its own Claude Code managed settings: those take precedence over the Claude Desktop policy, exactly as they do for local sessions. Check whether the build server has such settings before assuming that your central policy is the one in force.